Arjun is debugging an odd answer from a long Claude Code session and needs to see exactly what was sent to the model and what came back. He has started building a small logging proxy to capture the traffic.

Claude Code can emit it through OpenTelemetry instead. `OTEL_LOG_RAW_API_BODIES` logs Anthropic Messages API request and response JSON as `api_request_body` and `api_response_body` events. The value `1` gives inline bodies truncated at the content limit. The form `file:<dir>` writes untruncated bodies to disk and emits a `body_ref` path instead, which suits Arjun's long session:

```bash
export OTEL_LOG_RAW_API_BODIES="file:/home/arjun/api-bodies"
claude
```

The variable is disabled by default, and bodies can include the entire conversation history. It can be set in the shell, user settings, or managed settings. Claude Code ignores it in project and local settings.